**Q: I'm new to administering Claude for Government. How do I make an admin API key for a script, and can I look it up again later?**

Create it in the organization admin portal:

1. Go to **Settings > Admin API keys**.
2. Under **This key can read**, make sure that **Compliance activity feed**, **Usage and cost reports**, or both are selected. Each option needs its setting (**Compliance API** or **Analytics API**) to be on.
3. Enter a name and click **Create key**.
4. Copy the key, store it somewhere safe, and click **Done**.

You can't look it up later, because the full key is shown only once. If you lose it, create a new key and revoke the old one.